If one CAD variant ends up with two documents, the manifest listing the run cannot say which is authoritative. Duplicates are possible after a partial batch, a re-run, or a call that executed twice. Claude avoids them by first searching for a document that matches both the variant's name and its parameter values, and reusing any match instead of making another copy. This idempotent generation belongs to the design-space-explore skill in Anthropic's Claude for Manufacturing plugin, where the reused document is entered in the manifest with its reference as `reused_existing`.